What happens to your data if the older release of self-hosted Claude Managed Agents turns out to reject the migrated database? It stays as it was, because a refusing release modifies nothing, and restoring the backup remains an option. That is why an operator unsure of the right rollback method should attempt a redeploy of the old release first. With 0.16.x or earlier as the target, weigh the session risk: work handled by the new release can fail, end, or lose the files in `/workspace` after the redeploy.